**Q: Does the response-class shake-up in `anthropic` Python SDK 1.x hit `.with_streaming_response` too?**

It does not, and you can leave that code exactly as it is. In 0.x, `.with_streaming_response` already returned `APIResponse` on sync clients and `AsyncAPIResponse` on async clients. The 1.x change runs in the other direction: `.with_raw_response`, which used to return `LegacyAPIResponse`, now adopts those same two classes.

So when you go through the codebase for this part of the 0.x to 1.x upgrade, look for `.with_raw_response` and edit the values that come from it. Call sites that use `.with_streaming_response` were already written against the classes that 1.x uses for both accessors.